A business development rep heading into a first meeting hopes the generated company profile will list the CEO and CFO. The document arrives with no leadership block at all.

That follows Data Integrity Rule 10 of the tear-sheet skill in the S&P Global plugin (anthropics/financial-services repository). According to the skill, no S&P Global tool returns executive or management data. Claude must not populate management names, titles or biographical details from training data, because doing so violates Rule 1, which makes S&P Global tools the only source for financial data, and produces stale information. If a template contains a management section, Claude omits it entirely.

Ownership structure is treated differently. Institutional holders, insider % and PE (private equity) sponsor may be included only if the tools return them, gated with "data permitting."